**Side by side: disabling all thinking versus only up-front thinking on Claude models**

Thinking is reasoning that a Claude model produces as tokens in addition to its reply. The Claude API offers, on some models, two ways of cutting it for speed, and they target different waits.

| | Thinking off | Up-front thinking off |
|---|---|---|
| What goes away | The thinking tokens | The think that opens a reply |
| Wait it targets | The whole task, usually shorter | Time to first visible output |
| When it helps | Usually | Only where replies would open with a long think |
| Quality risk | Can be a large share | Can cost quality too |

Turning thinking off entirely is the steepest capability trade among the latency levers. It also needs a second measurement: certain models carry their reasoning over into the visible reply, so track output tokens along with seconds.

The up-front variant is narrower. A chat product whose replies already start promptly has nothing to gain from it and still risks quality.

Two availability limits apply to both columns. First, support varies by model. Some models accept such a setting at some effort levels (effort governs how many tokens the model spends), while other models reject it. Confirm support for the exact model and effort level in use.

Second, these settings may not combine with per-message effort, the form that changes effort between user turns while keeping the cached prefix. An application that raises effort only for hard turns should verify the combination first, and may have to choose between the two techniques.